A customer success manager submitted his Claude plugin for the organization's library last week. He has since realized it references an outdated process and would rather pull it back than have an Owner spend time on it. He also isn't sure whether a decision has been made already.

The plugin's own page answers both needs. After a member selects **Publish to org** on a Claude Team or Enterprise plan, that page shows whether the submission is waiting for review, denied, or published. He can reach it from his plugins list at `https://claude.ai/customize/plugins/yours`.

If the status is still waiting, he can withdraw the submission from that same page. Editing the plugin wouldn't repair the pending request, because under the **Requires review** setting the submitted version is frozen.